**Billing each customer by `input_tokens` from the Claude API response. We just enabled prompt caching. Still accurate?**

It now undercounts. With prompt caching on, `input_tokens` covers only the uncached tokens after the last cache breakpoint, which is typically far less than the full input. Add all three usage fields:

```text
total_input_tokens = cache_read_input_tokens + cache_creation_input_tokens + input_tokens
```

Take a request with a cached 200k-token document and a 50-token question. `cache_read_input_tokens` is 200,000, `cache_creation_input_tokens` is 0 and `input_tokens` is 50, for a total of 200,050 tokens. Your current logic would record 50. The same three-field breakdown is what you need for understanding both your costs and your rate limit usage.